# Comparing `workspace:read` and `workspace:read:admin` in Zoom's classic OAuth scopes

Zoom's classic OAuth scopes are named permissions, each associated with a list of APIs. The reference bundled with the partner-built Zoom plugin for Claude (repository anthropics/knowledge-work-plugins) lists two read scopes for workspace reservations. `workspace:read` is described as "View workspace reservation information" and has seven APIs. `workspace:read:admin` is described as "View workspace reservation information for the account" and has 14.

| API | `workspace:read` | `workspace:read:admin` |
|---|---|---|
| List workspaces | Yes | Yes |
| Get a workspace's reservations | Yes | Yes |
| Get a workspace reservation by reservationId | Yes | Yes |
| Get a desk assignment | Yes | Yes |
| Get a location's hot desk usage | Yes | Yes |
| List workspace additional information with time range | Yes | Yes |
| Get a workspace location floor map | Yes | No |
| Get a user's workspace's reservations | No | Yes |
| Get Workspace Calendar Free/Busy Event | No | Yes |
| Get a workspace | No | Yes |
| Get a workspace QR code | No | Yes |
| Get a workspace asset | No | Yes |
| Get all workspace assets | No | Yes |
| List released workspaces by timeout | No | Yes |
| List workspace reservation questionnaires | No | Yes |

Six APIs are shared, eight appear only under the admin scope, and one appears only under the non-admin scope. That one is Get a workspace location floor map, so in this reference the admin scope's list does not contain everything that `workspace:read` lists.